Claude Fable 5.2 and Claude Mythos 5.2 are grouped differently for rate limits. The groups are:

- Claude Fable 5.2: a limit of its own.
- Claude Fable 5.1 and Claude Fable 5: one combined limit, which Claude Fable 5.2 doesn't draw on.
- Claude Mythos 5.2, Claude Mythos 5.1, and Claude Mythos 5: one combined limit for all three.